Version `text_editor_20250728` of the text editor tool, which Claude uses to view and edit files, was released by Anthropic on July 28, 2025. The update fixed some issues and added one optional parameter, `max_characters`, which controls truncation when viewing large files. In every other respect it was identical to `text_editor_20250429`. A tool definition for the Messages API that sets the parameter looks like this:

```json
{
  "type": "text_editor_20250728",
  "name": "str_replace_based_edit_tool",
  "max_characters": 10000
}
```